# Checklist: verifying GitHub access in Claude Tag

Run through these checks after linking a GitHub organization and granting repositories to Claude through the Claude GitHub App.

- [ ] **The link is live.** At claude.ai/admin-settings/source-control, the **GitHub** section shows your GitHub organization as **Connected**. If you see **Needs permissions** instead, the installation is still waiting on a GitHub organization owner, and **Review permissions** opens the approval on github.com.

- [ ] **The installation count looks right.** In Claude Tag admin settings, select the **Claude's connectors** tab under **Claude's access** and select **GitHub**. The page shows the number of GitHub accounts the Claude GitHub App is installed on.

- [ ] **The grants are what you intended.** On that same page, the **Access from** table lists every repository picked for a place (Slack, a workspace or a channel) and every repository a bundle holds. **Set by** reads **Here** for a repository picked for a place, and gives the bundle's name for one held in a bundle. **Used at** names where each entry applies.

- [ ] **The test starts clean.** After a repository has been granted, begin a fresh thread in the channel and put the repository's name in the first message.

- [ ] **The whole path works.** Open a draft pull request from a test channel. This is the end-to-end check.

One result shouldn't be counted as a failure of these checks. A 403 that names a GitHub Actions operation, such as "repository_dispatch is not permitted for this session type.", is a different kind of error and carries no information about whether Claude has access to the repository.